**Keeping an MCP server's OAuth token fresh in Claude Managed Agents**

A developer who wants an agent's OAuth token for an MCP (Model Context Protocol) server renewed without writing refresh logic can leave that job to Claude Managed Agents. The platform obtains new tokens through the `refresh_token` grant defined by standard OAuth 2.0. To get this auto-refresh, the token is stored in a vault, the Anthropic-managed credential store, as a credential of type `mcp_oauth`.